An infrastructure developer at a language-learning company already connected one Amazon S3 bucket to hold safety data from the company's Claude tutor. A second product, an essay feedback tool, is launching, and he plans to add another bucket to the same deployment definition.

These buckets are customer-owned storage for Enterprise Frontier Safeguards (EFS), a beta offering in which encrypted safety data is written to the customer's cloud account. Connecting more than one bucket in the same AWS account is supported. The condition concerns how they are deployed: each bucket needs its own CloudFormation stack or its own Terraform folder.

Extending the first definition is thus the wrong approach. If he used CloudFormation, he creates a second stack for the new bucket. With Terraform, he sets up a separate folder. The AWS account stays the same in both cases.